**What Claude Code's picker shows once its built-in rows are replaced**

Three kinds of rows remain after an administrator replaces the built-in model list through `"modelPicker": { "replaceBuiltInOptions": true, ... }` in Claude Code's managed settings. One is **Default**. The second kind comes from the entries in `options`, such as **opus**. The third is whatever other model the session is using at the time. To see this result and verify the setting, start a fresh session and run `/model`.